# Worked example: tracing an onboarding week in the Compliance API feed

An administrator wants to reconstruct how a new team arrived, using the Compliance API endpoint `GET /v1/compliance/activities`. The first request covers identity provider connections:

```http
GET /v1/compliance/activities?activity_types[]=org_idp_connection_created&activity_types[]=org_idp_connection_updated&activity_types[]=org_idp_connection_deleted
```

It returns one `org_idp_connection_created`, so a connection was added to the parent organization, and one `org_idp_connection_updated`, so a connection's settings were changed. There is no `org_idp_connection_deleted`, the type that would have meant a connection left the parent organization and took the settings referencing it along.

Invites come next. The feed holds `org_member_invites_enabled`, recorded when an admin enabled member invites (the opposite switch is `org_member_invites_disabled`). It also holds several `org_user_invite_sent` entries, one `org_user_invite_re_sent` and a number of `org_user_invite_accepted` entries. One `org_user_invite_rejected` and one `org_user_invite_deleted` account for invites that ended without acceptance.

Other people asked to join. Their requests show as `org_join_request_created`, with outcomes of `org_join_request_approved` for an admin's approval, `org_join_request_instant_approved` for an instant one, and `org_join_request_dismissed` or `org_join_requests_bulk_dismissed` for dismissals. The administrator leaves out `org_parent_join_proposal_created` and `org_join_proposal_decided`, which concern parent-organization join proposals and the decision to approve or reject them.

The last request looks at read access during the week. `org_users_listed` and `org_invites_listed` record lists being retrieved, `org_user_viewed` and `org_invite_viewed` record single items being viewed, and one `org_members_exported` entry shows that the members list was exported as CSV.